**Decision guide: how to get material in front of Claude Tag**

Claude Tag is Claude working in a Slack workspace. With a task in hand, it reads the thread where it was tagged and can search public channels, and its reach outside Slack is set by what the admin connected. The right way to share something depends on where it lives.

**The material is a webpage or an online document.** Paste the link if your admin allowed that site for the channel. If the file sits behind your own login, the link also works when you have allowed Claude to use your claude.ai connectors. Without either, Claude says that it can't reach the link.

**The material is a screenshot, another image or a PDF.** Attach it, and Claude reads it directly. Images can be up to about 3.75 MB each and PDFs up to 5 MB each.

**The material is a spreadsheet, code, an archive or a document.** Attach these too, at up to 100 MB each. Claude places them in its working files and opens them when the task calls for them.

**There are many files.** Keep each message to 5 attachments, since Claude ignores the sixth and any after it.

**The material is part of your personal Slack setup.** Slack doesn't expose your sidebar, notification preferences, channel membership, or DMs between you and other people to apps, so Claude can't look at them. For help organizing channels, paste the list or attach a screenshot of it. Claude can propose a scheme, and you apply it yourself.